# Review notes: a team runbook entry for Claude Code auto-fix

**Draft under review**

> Auto-fix works on any repo. Ask Claude to watch the PR. Claude comments under its own name, so our workflows ignore it.

**Comment 1, on "works on any repo."** State the prerequisite. Auto-fix, where Claude monitors a pull request and automatically handles CI failures and review comments, depends on the Claude GitHub App being installed on the repository. Link https://github.com/apps/claude.

**Comment 2, on "Ask Claude to watch the PR."** Correct, but say where. From the Claude mobile app, a message such as "watch this PR and fix any CI failures or review comments" enables it. For any PR that already exists, paste the URL into a session and tell Claude to auto-fix it.

**Comment 3, on "under its own name."** This is wrong. When Claude answers a review thread, the reply is posted with the user's GitHub account and displays the user's username. A label on each reply marks it as coming from Claude Code, so reviewers can tell the agent wrote it.

**Comment 4, on "our workflows ignore it."** Blocking. Replies made on a user's behalf can trigger automation that listens for comments: Atlantis, Terraform Cloud, or custom GitHub Actions running on `issue_comment` events. Add two steps to the runbook. Review a repository's automation before enabling auto-fix, and consider disabling auto-fix wherever a PR comment is able to deploy infrastructure or run privileged operations.